The comment-to-dm component is part of the Chatamatic plugin on the Claude marketplace. Its description says it is for setting up comment-to-DM and keyword DM campaigns with Chatamatic (DM means direct message) on Instagram, Facebook, WhatsApp, Threads and LinkedIn. Such a campaign is triggered when someone comments, DMs or messages a keyword. As an example of the prompt that invites people to use a keyword, the description gives "Comment GUIDE and I'll send you…".